**Q: If I only watch one CFPB address, the newsroom page gives me the widest view, doesn't it?**

No, the activity log is broader. The source catalog for the reg-feed-watcher skill, in the regulatory-legal plugin of Anthropic's claude-for-legal repository, calls `consumerfinance.gov/activity-log/` the broadest single URL for the CFPB.

The newsroom at `https://www.consumerfinance.gov/about-us/newsroom/` is the catalog's listed CFPB entry. It is an HTML page with no authentication that covers rules, enforcement, circulars and the blog, and it offers an RSS subscription on the page. The catalog adds that major CFPB rules also appear in the Federal Register. Its URLs were verified as of May 2026.